At a catering business, an assistant built on the Claude API helps staff plan event menus over long conversations. The developer, Jonas, is happy to see the early brainstorming boiled down to a summary. The last few exchanges are different: they hold the exact guest count and the wording of the final menu, and he wants them left untouched.

With on-demand compaction, Jonas can keep recent turns word for word after the summary. The feature, announced September 14, 2026, is in beta on select models on the Claude API with the `compact-2026-09-04` header. His application sends the top-level `compaction` parameter and gets back a signed compaction block, which summarizes the messages it sent. On later requests the block goes first, replacing those messages, and the recent turns follow it in their original wording.